**Q: I'm in a terminal in my project folder and I'd rather continue in the Claude desktop app. Can I jump there from the command line?**

Use the `--desktop` flag, which Claude Code 2.1.285 added on September 29, 2026. On its own, it opens the Claude desktop app on the current directory. Paired with `--continue` or `--resume <id>`, it opens the desktop app on a session instead.

```
claude --desktop
claude --desktop --continue
claude --desktop --resume <id>
```

Pick the first form when you want the desktop app pointed at the folder you are standing in. Pick one of the other two when you want to carry on a Claude Code session, and replace `<id>` with that session's ID when using `--resume`.